**The "all of X" failure in MCP apps**

The payload-budgeting reference of `build-mcp-app`, a skill in Anthropic's mcp-server-dev plugin for adding interactive widgets to MCP servers, describes an app that works for one query but breaks when asked for "all of X". The likely explanation it gives is volume: row count × column count crossed the cap that the host application places on tool-result text. On claude.ai and Claude Desktop, that cap sits at roughly 150,000 characters.